# Office hours: "Won't low effort just fail more of my coding tasks?"

**Student:** My agent fixes bugs with Claude Opus 5.5 at `high` effort, the setting that trades cost for intelligence. What do I lose by lowering it?

**Instructor:** On Anthropic's SWE-bench Pro subset, the default, `medium`, scored about 2.5 points below `high` at about 70% of the cost per task. At `low` the drop was about 8 points, for about a third of the cost. Those ratios were taken from unrounded costs.

**Student:** Eight points is too many.

**Instructor:** For a single pass, perhaps. If you can tell which tasks failed, you can escalate, which means re-running only the failures at `high`. With `low` as the first pass, Claude Opus 5.5 solved 96.4% to 97.5% across run pairings for about $0.17 USD. Everything at `high` once solved 94.8% to 95.8% for $0.29 USD.

**Student:** Then a stronger first pass should do even better.

**Instructor:** It cost more and showed no clear gain. Beginning at `medium` gave 96.0% to 97.1% for about $0.24 USD, and `high` re-run on its own failures gave 96.9% for $0.31 USD.

**Student:** The benchmark is public. Could the model have seen the answers in training?

**Instructor:** Partly, yes. A model judge found strong signs of recall on some problems, and Anthropic recounted the effort and re-run comparisons, among others, without them. Every direction held and every tie stayed a tie. Score gaps shifted by less than 2 points, and cost ratios by at most 11% of their value. Models might have seen the unflagged problems too, so an effect of recall remains possible. Confirm the policy on your own bugs.